`JsonOutputFormat.builder()` is the innermost of three chained builders that deliver a finished raw schema in a Claude Java SDK request for structured outputs, where Claude's response follows a JSON schema. Its result goes to `OutputConfig.builder().format(...)`, and that config goes to `MessageCreateParams.builder().outputConfig(...)`. An `AnthropicClient` obtained from `AnthropicOkHttpClient.fromEnv()` then sends the params.

```java
AnthropicClient client = AnthropicOkHttpClient.fromEnv();

MessageCreateParams createParams = MessageCreateParams.builder()
    .model(Model.CLAUDE_OPUS_5_6)
    .maxTokens(1024)
    .outputConfig(OutputConfig.builder()
        .format(JsonOutputFormat.builder().schema(schema).build())
        .build())
    .addUserMessage("Extract the contact details from this email: ...")
    .build();

client.messages().create(createParams);
```